**My `cdk deploy` update of the Claude Code Agent stack failed halfway. How do I see what went wrong and get back to a working state?**

For Anthropic's riv2025-long-horizon-coding-agent-demo repository, the infrastructure README handles a failed stack update through CloudFormation, the AWS service for which CDK synthesizes its template. List the stack's events first, and roll back only if needed:

```bash
# View stack events
aws cloudformation describe-stack-events \
  --stack-name claude-code-dev

# Rollback if needed
aws cloudformation rollback-stack \
  --stack-name claude-code-dev
```

Both commands target the stack named `claude-code-dev`. Keep in mind that the repository was built for the AWS re:Invent 2025 demo and is now archived: the code is provided as-is, and issues and pull requests will not be reviewed.